The hiring-screener skill in Anthropic's small-business plugin lists silence toward candidates among its failure modes. It holds that a two-week no-reply costs more goodwill than any decline, because the candidate tells people, and in a trade in a mid-size town the story reaches someone the owner wants to hire next year. The skill therefore tells Claude to draft replies to every candidate in the same pass. Declines go out as soon as the decision is real, not when the role closes.